Rafael, a contractor, inherited a Windows tool that pulls webcam frames from meeting participants. His client now wants the presenter's spreadsheet instead of faces, and he needs to know which setting selects one stream or the other.

In the Zoom Meeting SDK, as shown in the Windows guide of the Zoom plugin (anthropics/knowledge-work-plugins), the choice is the `RawDataType` enum, which has exactly two values:

```cpp
enum RawDataType {
    RAW_DATA_TYPE_VIDEO = 0,  // Video frames
    RAW_DATA_TYPE_SHARE       // Screen share frames
};
```

`RAW_DATA_TYPE_VIDEO`, equal to 0, selects video frames, and `RAW_DATA_TYPE_SHARE` selects screen share frames. The value is the second argument when the renderer subscribes to a user. To receive the spreadsheet, Rafael subscribes to the sharing user with the share type:

```cpp
err = g_shareRenderer->subscribe(userId, RAW_DATA_TYPE_SHARE);
```